**Where Skill-generated files show up in a response**

When Claude builds a document with an Agent Skill in the Messages API, the Skill's code is run by the code execution tool using that tool's Bash sub-tool. This explains where to look for the output. Under current tool versions such as `code_execution_20260521`, the response content includes a block of type `bash_code_execution_tool_result`, and the files created are listed within it as `bash_code_execution_output` items. This Python SDK snippet prints their file IDs:

```python
for block in response.content:
    if block.type == "bash_code_execution_tool_result":
        if block.content.type == "bash_code_execution_result":
            for output in block.content.content:
                print(output.file_id)
```